**How to take a Zoom Video SDK for Windows object from creation to teardown**

The Zoom plugin for Claude, kept in the `anthropics/knowledge-work-plugins` GitHub repository, includes a C++ API reference for the Zoom Video SDK on Windows. These steps use the calls it declares on the main interface, `IZoomVideoSDK`.

1. Get the SDK object from the factory function `CreateZoomVideoSDKObj()`, which returns an `IZoomVideoSDK*`.
2. Call `initialize(ZoomVideoSDKInitParams& params)` once. It returns a `ZoomVideoSDKErrors` value, and the `domain` field of the parameters is required.
3. Register for events with `addListener(IZoomVideoSDKDelegate* listener)`. `IZoomVideoSDKDelegate` is the callback interface, and the call returns `void`.
4. Join with `joinSession(ZoomVideoSDKSessionContext& params)`, which hands back an `IZoomVideoSDKSession*`. The context requires `sessionName`, `userName` and a JWT `token`.
5. Ask `isInSession()` for a `bool` state check, or `getSessionInfo()` for the current session pointer.
6. For teardown, the available calls are `leaveSession(bool end)`, `removeListener(...)`, `cleanup()` and `DestroyZoomVideoSDKObj()`.

```cpp
void run(IZoomVideoSDKDelegate* listener, ZoomVideoSDKSessionContext& context) {
    IZoomVideoSDK* sdk = CreateZoomVideoSDKObj();

    ZoomVideoSDKInitParams params;
    params.domain = L"https://zoom.us";
    ZoomVideoSDKErrors err = sdk->initialize(params);

    sdk->addListener(listener);
    IZoomVideoSDKSession* session = sdk->joinSession(context);
}

void shutDown(IZoomVideoSDK* sdk, IZoomVideoSDKDelegate* listener, bool end) {
    if (sdk->isInSession()) {
        sdk->leaveSession(end);
    }
    sdk->removeListener(listener);
    sdk->cleanup();
    DestroyZoomVideoSDKObj();
}
```

Both `leaveSession` and `cleanup` report their outcome as `ZoomVideoSDKErrors`, while `removeListener` returns nothing. The destroy function is declared as `void DestroyZoomVideoSDKObj();`, so it takes no pointer argument.